**Design note: adopting Managed Agents outcomes for financial models**

*Proposal.* Generate DCF (discounted cash flow) spreadsheets with outcomes in Claude Managed Agents. An outcome gives a session a picture of the finished result and a way to measure quality, and the agent self-evaluates and iterates until it meets that target.

*Availability.* The feature is beta, with the header `managed-agents-2026-04-01`. It can be used on three platforms, in beta on each: the Claude API, Claude Platform on AWS, and Claude Models on Google Cloud (Anthropic managed).

*Data retention.* Outcomes are not eligible for Zero Data Retention (ZDR). The one exception is self-hosted Managed Agents under Legacy ZDR. A session is a stateful resource, and its transcript stays until we delete it, so removing transcripts is a step we take ourselves.

*Rubric.* Quality is measured by a rubric, a markdown document of criteria that an automatically provisioned grader applies to the spreadsheet. We have none yet, but we do have a model our analysts consider good. The plan is to show that workbook to Claude, ask it to analyze why the content is good, and turn the answer into criteria, an approach that often beats writing criteria without an example.

*Wording standard.* The grader scores each criterion on its own, and vague lines lead to noisy evaluations. Each line must therefore be explicit and checkable. These pass our standard:

```markdown
## Output Quality
- Key assumptions are on a separate "Assumptions" sheet
- Sensitivity analysis on WACC and terminal growth rate is included
```

A line like "The data looks good" does not.